Suppose an earlier review by Code Review in Claude Code left Important findings on a pull request, they are still open, and Code Review keeps that earlier result after the newest push. The **Claude Code Review** check run then reads **Code review not repeated — earlier findings still open**. Pushing a fix is one way forward. The other is to ask for a review regardless with this pull request comment:

```
@claude review
```